**`--add-dir` and `/add-dir` in Claude Code**

`--add-dir` is a Claude Code CLI argument for specifying additional working directories. It was added in version 1.0.18 on June 9, 2025. Claude Code also has an `/add-dir` command, which gained tilde (`~`) expansion support in version 1.0.42 on July 3, 2025. After that change, a path given to the command could start with `~`:

```
/add-dir ~/shared-lib
```